**Surely I still need an Anthropic API key header, even going through Google? And a header to select the workspace?**

Neither one. Claude Models on Google Cloud (Anthropic managed) doesn't use API keys, so leave `x-api-key` off the request. Authentication is a Google access token sent as a Bearer credential:

```text
Authorization: Bearer <Google access token>
```

Leave out `anthropic-workspace-id` as well. The workspace ID is a segment of the URL path, so the address already says which workspace the request belongs to:

```text
https://claude.googleapis.com/v1/projects/{project}/locations/global/workspaces/{workspace}/invoke/v1/messages
```

Together with the base URL, which replaces `https://api.anthropic.com`, these are the three differences to apply to a Claude API request. The `anthropic-version` and `anthropic-beta` headers carry over unchanged.